In late 2025, a small studio was building a testing agent for its point-of-sale software. The agent had to read screenshots, click through the interface and patch the bugs that it found. The team wanted a top-tier model but had found earlier Opus models too expensive.

Claude Opus 4.5 fit all three parts of the job. Anthropic launched it on November 24, 2025 as its most intelligent model at the time, combining maximum capability with practical performance. It was aimed at complex specialized tasks, professional software engineering and advanced agents.

The launch reported step-change improvements in vision, coding and computer use, which line up with reading screenshots, fixing code and operating an interface. The price point was more accessible than that of previous Opus models. The effort parameter, launched in beta for Opus 4.5 the same day, added control over token usage.